**The `type` key when writing Notion blocks**

The `type` key is handled differently in the two Notion API operations that write blocks. Appending, done with `PATCH /blocks/{id}/children`, requires every element to carry `type` along with the matching payload key:

```json
{"type": "paragraph", "paragraph": {"rich_text": [...]}}
```

Updating an existing block with `PATCH /blocks/{id}` omits `type`, and the body has the form `{<type>: {...}, archived?}`. The notion-api skill in Anthropic's claude-tag-plugins repository states both rules in its Notion API reference.